Planning how much execution code a Claude API integration needs starts with asking who runs each Anthropic-provided tool. Bash, memory, wait, text editor, browser use and computer use leave execution to your application under Anthropic's schema, which makes them client tools. Code execution, tool search, advisor, web fetch, web search and the MCP connector execute on Anthropic's infrastructure, which makes them server tools. A single `tools` array holds both groups plus your own definitions.